A junior security analyst is handed two chores for the week: label a long list of servers and laptops so they can be grouped, and build a summary screen for the leadership meeting. Both are routine, both are slow by hand, and she asks her lead whether software could do them. These two jobs, asset tagging and dashboard creation, are the examples given in Tenable Hexa AI's Claude Marketplace listing. The listing says the product eliminates friction-heavy manual work and executes routine operations like these in seconds, under the heading of completing manual tasks with machine speed. The speed is the listing's claim. Hexa AI is the agentic AI engine of the Tenable One Exposure Management Platform and is powered by Claude.